Two routes lead to a chosen inference location on the Claude Messages API. One is a default for the whole workspace, which covers requests that express no preference. The other works one request at a time: any `POST /v1/messages` call can name its own geography through the `inference_geo` parameter, and the choice affects only that call. The parameter requires a Claude 4.6 or later model, with a 400 error on older ones. The workspace default cannot be edited on Claude Models on Google Cloud (Anthropic managed).